**Will QuickDesign refuse to publish a sales campaign if I don't supply a Meta pixel?**

No, the publish still goes through. According to the QuickDesign skill's Deploy Meta reference, running `quickdesign meta publish` with the `OUTCOME_SALES` objective and no `--pixel` flag does publish, but it "cripples optimization". The skill therefore recommends a pixel for that objective even though the pixel is optional. To find one, list the pixels on your ad account with the QuickDesign CLI:

```bash
quickdesign meta pixels --account act_X
```

Then pass its id when publishing, for example `--objective OUTCOME_SALES` together with `--pixel 987654`.